**Q: I ran a Zoom webinar practice session to test my RTMS app and nothing fired. My guess is that events only start once the webinar is live. Correct? Also, can I pull poll results through RTMS?**

Your guess matches the RTMS troubleshooting guide in the partner-built Zoom plugin of Anthropic's knowledge-work-plugins repository. It says practice sessions are not documented for RTMS support, and that RTMS events are expected when the webinar goes live to attendees, not during practice sessions.

Poll results are not available this way. The same guide states that webinar Q&A and Polls data are not exposed via RTMS.